The legal-response skill in Anthropic's legal plugin tells Claude to search local settings, such as `legal.local.md` or a templates directory, for response templates. If templates are configured, Claude is to load the one that matches the inquiry type and identify its required variables: recipient name, dates and specific details. If none are configured, the skill has Claude tell the user so, offer to help create a template and provide a reasonable default response structure based on the inquiry type.